Priya runs quality checks for a shipping company's old desktop booking program. She wants Claude to work with the program on a test screen that is 1280 pixels wide and 800 pixels tall, and she needs to tell the API about that screen.

The computer use tool in Claude's beta Messages API (`POST /v1/messages`) fits this job. Its `computer_20251124` version, the object `BetaToolComputerUse20251124`, has four required fields. `type` must be `"computer_20251124"` and `name` must be `"computer"`. The other two, `display_width_px` and `display_height_px`, are numbers that give the screen's dimensions in pixels. For Priya's test screen, the JSON tool definition is:

```json
{
  "type": "computer_20251124",
  "name": "computer",
  "display_width_px": 1280,
  "display_height_px": 800
}
```

The dimensions are written as numbers, not as quoted strings. Every other field of this tool version is optional.